A runner created without a message thread is free of one restriction in the Claude SDK's beta tool runner. By default the runner uses a thread wherever threads are available, and on a thread you can't edit the system prompt, the tools or the fixed parameters. Dropping the thread removes only that limit. On models with preserved thinking, editing content that was already sent can still fail, for an unrelated reason.